**Repetition and parallelism in Claude Code plugin evals**

Plugin evals run one agent session at a time unless told otherwise, and they can run as many as 8 together. Parallel sessions all draw on the same rate limit, which is yours. The option that raises the count is `--concurrency`, or `-j`. Repetition is separate: a case repeats per arm (with-plugin or no-plugin) according to its `runs` setting, or 3 times when it has none. Override that with `--runs`. Both options belong to `claude plugin eval`, in Claude Code v2.1.269 and newer.